**Why `edit` fails inside one memory store**

An agent on a self-hosted Claude Managed Agents worker (beta) may find that `edit` and `write` reject files in one memory store's directory. If the store was attached to the session with `access: "read_only"`, that is expected. `EnvironmentWorker`, the end-to-end worker in the Python, TypeScript and Go SDKs, registers such directories automatically. The refusal covers those two tools and is no sandbox boundary, since `bash` falls outside it. The option that holds these directories is `read_only_roots` (TypeScript: `readOnlyRoots`; Go: `ReadOnlyRoots`).